# Cutover checklist: application code moving from Amazon Bedrock to Claude Platform on AWS

Work through this list per service. SigV4 request signing stays available after the move. The signing context, base URL, API format, model IDs, SDK client and package, streaming format, request headers and region availability are all subject to change, and the amount of work depends on the Bedrock integration you start from.

**1. Record the starting point.** It is either `bedrock-mantle` (Claude in Amazon Bedrock, which speaks the Messages API) or `bedrock-runtime` (InvokeModel and Converse).

**2. Swap the dependency.** Bedrock packages such as `anthropic[bedrock]` and `@anthropic-ai/bedrock-sdk` give way to these:

| Language | Package |
| --- | --- |
| Python | `anthropic[aws]` |
| TypeScript | `@anthropic-ai/aws-sdk` |
| C# | `Anthropic.Aws` |
| Go | `github.com/anthropics/anthropic-sdk-go/v2/aws` |
| Java | `com.anthropic:anthropic-java-aws` |
| PHP | `anthropic-ai/sdk` |
| Ruby | `anthropic` |
| Rust | `anthropic --features aws` |

PHP and Ruby keep the package name they had on Bedrock.

**3. Swap the client.** Remove `AnthropicBedrockMantle` from `bedrock-mantle` services, and `AnthropicBedrock` or the Bedrock SDK from `bedrock-runtime` services. The replacement is a platform-specific client, `AnthropicAWS` in Python, and it is in beta.

**4. Confirm the workspace header.** Inference and resource requests must carry `anthropic-workspace-id`. Neither Bedrock integration uses it, so existing code has no equivalent to rename.

**5. Handle payloads according to step 1.** A `bedrock-mantle` service keeps its request bodies, and its edits are the base URL, the SigV4 service name, the model IDs and the new header. A `bedrock-runtime` service makes those edits and also rewrites its request and response shapes into Messages API format.